A pharmacy chain runs a stock assistant on the Claude API from about 1,400 store computers, and its network engineer plans to register each computer's public address as trusted. That plan is too large for IP allowlisting (beta), the feature that denies covered requests from unlisted addresses: an organization's list holds up to 1,000 entries.

The limit counts entries, and one entry can be a single address such as `203.0.113.5` or a CIDR range such as `203.0.113.0/24`, which covers a block of addresses. Where the stores' public addresses fall inside blocks that the chain trusts, the engineer can enter ranges and stay under 1,000. Ranges can be no broader than `/8` for IPv4 or `/32` for IPv6. The same list covers the entire organization, so servers, CI and offices share those entries.